**Q: Totally new here. I want to call Claude from my own code. What's the very first thing I need?**

You need an API key. A developer gets one from platform.claude.com, which is the Claude Console, and that step comes before installing an SDK or writing a request to the Claude API.

Once the key exists, put it in an environment file such as `.env.local` so that it stays out of version control, and don't paste it into a source file. For a TypeScript project, the next step is the SDK:

```
npm install @anthropic-ai/sdk
```

With the key from the Claude Console stored and the package installed, you can send a first request through the SDK's `messages.create` function.